**Q: I assumed the `agent` on a Bedrock session is a live pointer to whatever my agent definition currently says. Is that how it works?**

That isn't how it is defined. In the beta Claude Managed Agents API for Amazon Bedrock, a session's agent is represented by the object `BetaManagedAgentsBedrockSessionAgent`, which is the resolved `agent` definition for that `session`. It is a snapshot of the `agent` taken at the time the session was created. To alter the agent configuration of a session that already exists, there is a separate mid-session update type, `BetaManagedAgentsBedrockSessionAgentUpdate`, and it can change only `tools` and `mcp_servers`.